Docfarm, a document hosting and sharing plugin in the Claude marketplace, reviews documents before they go out. It gives instant scores and targeted suggestions for improving three aspects of a document: its design, its content and its storyline. The plugin's listing describes this scoring and advice as a way to turn an artifact "from a D into an A+."